**Q: Why would anyone wire two Claude models into one system? It sounds like extra plumbing to me.**

The reason is that spend is uneven across tasks. A few hard tasks tend to dominate the cost of a workload: on one 20-problem WideSearch run that Anthropic measured, two problems carried 43% of the spend. Running everything on a frontier model such as Claude Fable 5.2 means paying its rates for the easy majority too.

Multimodel strategies on Claude Platform exist to apply frontier intelligence to that hard tail while the remaining tasks avoid frontier rates. Anthropic measured a second model in two shapes, an advisor and an orchestrator. These strategies trade cost for intelligence, and they are narrower levers than prompt caching, which was usually the largest one in Anthropic's measurements.